**Q: We don't put API keys in our sandboxes at all, only other kinds of Claude credentials. Do the `limited` sandbox restrictions still concern us?**

They do. In Claude Managed Agents (beta), the outcome of a restricted call from a `limited` cloud sandbox depends on the kind of credential. Claude API access tokens fail in exactly the cases where API keys fail. Creating an agent with an access token from the session's organization, for instance, gets the same 400 that a key would.

Other Claude credentials that belong to another organization fail on every restricted call. Timing follows the call: a few errors, such as the 403 on memory writes through the API, already apply, and the others arrive in stages from December 14, 2026.